Conventional commits are the commit message style used in the Claude Cookbooks repository, with the format `<type>(<scope>): <subject>`. The contributing guide lists eight types: feat (new feature), fix (bug fix), docs (documentation), style (formatting), refactor (code restructuring), test (tests), chore (maintenance) and ci (CI/CD changes).

```bash
git commit -m "feat(skills): add text-to-sql notebook"
git commit -m "fix(api): use environment variable for API key"
git commit -m "docs(readme): update installation instructions"
```